To see how a legacy system is put together, including its dependencies, data flow, entry points and business flows, a user of Claude Code's Code Modernization plugin runs `modernize-map <name>` and receives an interactive map. The earlier question of what the system is gets answered by `modernize-assess <name>`, covering inventory, complexity, debt, security and a recommended pattern. When many systems need comparing, `assess --portfolio <parent-dir>` surveys them and produces a one-page ranking.